Two engineers at a travel-itinerary startup disagree about whether the text their app gets from Claude is marked as AI-generated. One has been guessing from forum posts which models and platforms do this, and the other wants an authoritative list plus an explanation to share with their product manager.

The feature in question is Anthropic's text watermark, which text from supported Claude models carries. Two Anthropic publications answer their two needs. For coverage, the support article "How Claude marks AI-generated content" at https://support.claude.com/en/articles/16266773-how-claude-marks-ai-generated-content lists the models and platforms that the watermark covers. For background, the news post "How Claude's text watermark works" at https://www.anthropic.com/news/claude-text-watermark is the one to read. The engineers can look up their own model and platform in the support article, then forward the news post to the product manager.